**Checking and updating your Claude Desktop version**

*A coworker's Claude Desktop home screen looks different from mine, and we're both on Claude for Government. How do I tell which version I have, and how do I get the newer layout?*

Open **About** from the app's menu and read the number before the first dot. If it is 4 or higher, you have the newer home screen, with one message box and no choice between Chat and Cowork. A lower number means you are on an earlier version.

To move to the newer home screen, select **Check for Updates** in the app's menu. If you can't do that yourself, ask your IT administrator to update the app.